**Annotated listing: a Claude Managed Agents agent definition as a Python dict**

Python code passes an agent definition in the same shape as the JSON, as TypeScript does with an object literal and Ruby with a hash.

```python
agent = {
    "name": "Ops Agent",
    "model": "claude-opus-5-6",
    "mcp_servers": [{"type": "url", "name": "github", "url": "https://mcp.example.com/github"}],
    "tools": [
        {
            "type": "agent_toolset_20260401",
            "default_config": {"permission_policy": {"type": "auto"}},  # 1
            "configs": [
                {"name": "bash", "permission_policy": {"type": "always_ask"}},  # 2
                {"name": "web_fetch", "enabled": False},
                {"name": "web_search", "enabled": False},
            ],
        },
        {
            "type": "mcp_toolset",
            "mcp_server_name": "github",  # 3
            "default_config": {"permission_policy": {"type": "auto"}},  # 4
        },
    ],
}
```

1. The `auto` policy makes the server evaluate each tool call. In `default_config` it covers the whole prebuilt toolset. The same value also fits in a single `configs` entry or on a custom tool.
2. An entry in `configs` replaces the default for the tool it names. Here `bash` waits for approval, the two web tools are switched off, and the remaining tools stay on `auto`.
3. Declaring a server in `mcp_servers` is paired with a grant in `tools`. The `mcp_toolset` entry points to the server by the name `github`.
4. An MCP toolset keeps its policy in its own `default_config`. This line deserves a second look: with `auto`, calls to the third-party service can run while no one reviews them. MCP toolsets default to `always_ask`, which should stay unless the user asks for fewer approvals.

An older Python or TypeScript SDK release does not type-check `{"type": "auto"}`; that support begins with the release that adds it. The wire API accepts the value in either case.